**If I turn on Managed authorization for a Claude connector and our identity provider has a bad day, is everyone locked out?**

No, provided Browser sign-in is also on for that connector. Under Enterprise-managed auth, the Team and Enterprise feature that lets admins provision connector access centrally, Browser sign-in and Managed authorization can be enabled for the same connector at the same time. Claude then attempts Managed authorization first. If that attempt fails, the member is prompted to sign in individually. People can keep using the connector through their own sign-in while you get the identity provider issue resolved.